Three bug reports land on Fatima's desk during her on-call shift for an event-streaming iPhone app built on Zoom's Video SDK. One user can't get in at all, another sees media that won't change state, and a third says things have been erratic since the last update.

The fast decision tree in the Zoom plugin's Video SDK iOS 5-Minute Preflight Runbook (in Anthropic's knowledge-work-plugins repository) maps each symptom to causes:

| Symptom | Points to |
|---|---|
| Join fails immediately | Invalid or expired token, or a session field mismatch |
| Media state stuck | Listener binding/order issue, or a permission/device problem |
| Inconsistent behavior after update | Wrapper/native SDK version mismatch |

Fatima starts the first report with the token and the session fields (`sessionName`, `userName`, role type), the second with listeners, permissions and devices, and the third with SDK versions.